A test case, in the delegation diligence loop taught in Claude Academy's Claude 101 course, is a past analysis used to check whether AI can do the same work. It has two required parts: the raw data as it stood before the analysis began, and the results you obtained without AI. The raw data is what the AI works on. The earlier results serve as the right answers, and you need them to judge whether the AI can arrive at the same place.